A user whose attribution results are about to be saved in Common Room should see the segment's name and count and be asked before anything is created. A lookup for an existing segment of the same name belongs to the same stage, and the tool for it is `commonroom_list_objects`. Both the question and the name check are instructions to Claude in roi-attribution, a skill that links rep actions to Salesforce outcomes and ships in Common Room's partner-built plugin within Anthropic's knowledge-work-plugins repository.